**Q: I'm grading agent runs on A-2201 from the Agent SDK workshop's account-intelligence breakout. Beyond the final rating, what reasoning steps should I look for?**

A correct run on A-2201 (Pelledryn Data Sciences) in Anthropic's Agent SDK workshop (anthropics/agent-sdk-workshop) follows five steps:

1. The agent looks at the account's interaction history.
2. It finds the note that the executive sponsor is leaving, interaction INT-0917.
3. It cross-references the churn-signals playbook, `kb-churn-signals`.
4. It weighs the leading indicator, sponsor departure, against the lagging one, usage.
5. It recommends a specific recovery play.

A run that only summarizes the account record skips the history and the playbooks, so it misses the departure and typically recommends a standard renewal.